**Q: Our founder just calls the product an "AI tool," and honestly that's all I was planning to type. Will the ip-legal clearance skill accept that for the goods description?**

Expect a follow-up. The `/clearance` skill in Anthropic's claude-for-legal repository names "AI tool" and "platform" as examples of vague descriptions, and it tells Claude to push once for something concrete, in these words:

> Give me the actual thing a customer sees — is it a consumer mobile app, enterprise API, physical product, service? The classes turn on this.

The reason is that the trademark classes depend on what is really being offered, and the search is run across those classes. The instruction is to push once, in keeping with an intake that is meant to be quick.